**Writing one wrapper for Claude Opus 5, Sonnet 5 and Haiku 5.5 with a "no thinking" flag. Same payload for all three?**

The `thinking` value is identical, but the effort rule differs. All three models use adaptive thinking, where Claude determines when and how much to think, if the request omits the `thinking` parameter. Your flag therefore has to send `thinking: {"type": "disabled"}` explicitly.

| Model | ID | Effort condition for `disabled` |
| --- | --- | --- |
| Claude Haiku 5.5 | `claude-haiku-5-5` | `high` or below |
| Claude Opus 5 | `claude-opus-5` | `high` or below |
| Claude Sonnet 5 | `claude-sonnet-5` | None listed |

Effort is set in `output_config`, and `high` or below means `low`, `medium` or `high`. Don't extend the same payload to Claude Sonnet 5.5, where the Claude API answers the `disabled` type with a 400 error.